# Review of a Claude Enterprise custom role migration plan

An administrator submitted this plan for setting up role-based access control (RBAC) on a Claude Enterprise plan. The organization has never enabled group mappings, the setting that assigns roles from identity provider groups. Reviewer comments follow each item.

**Plan: "Turn on group mappings so we can migrate that way."**
Remove this step. Of the two migration paths, group mappings is meant only for organizations that already enabled it for role assignment. Everyone else uses the bulk assignment tool. Enabling group mappings during RBAC setup is risky: if all members haven't first been assigned to mapped groups, members can lose access to the organization.

**Plan: "Assume everyone is in a group, since team leads added their people."**
Check it instead. In Organization settings > Members, the Role and Group filters show who isn't assigned to any group. Clicking "Export CSV" gives the full member list with role and group columns, if you prefer to review a file. Place any unassigned members in the appropriate groups before migrating.

**Plan: "Select every member, Owners and Admins included, and set them to Custom."**
Narrow the selection. An Owner or Admin who is switched to "Custom" loses their Owner or Admin access. Include them only if you intend custom role permissions to replace what they had.

**Plan: "Next quarter, ask to move this organization under a different parent. Roles and groups should carry over."**
They won't. Moving an organization from one parent organization to another is done on request and is rare in practice. It leaves groups and roles undefined, so the plan needs a step to re-create both after the move.